When Cowork requires approval for each use of a connector tool that can make changes, one cause is that the organization disabled the "Always allow" option for connector tools. That setting leaves read-only connector tools untouched. The disabling of the option can be looked up in the Claude Compliance API activity feed at `GET /v1/compliance/activities`, where it is recorded under the activity type `org_cowork_mcp_always_allow_disabled`.